Halfway through moving a bird-sighting journal from Claude Models on Google Cloud (Google managed) to Claude Models on Google Cloud (Anthropic managed), its developer has replaced the client and set up access. What remains is a database column that stores which model writes each user's summaries. Some rows name Claude Haiku 4.5 and others name newer models, and she wonders whether the strings can be copied as they are.

It depends on the model's generation. For a model earlier than Claude 4.6, the `@` in front of the snapshot date, the date at the end of the ID, must become a hyphen:

```text
Google managed:     claude-haiku-4-5@20251001
Anthropic managed:  claude-haiku-4-5-20251001
```

She updates the Claude Haiku 4.5 rows that way. The rewrite rule applies only to models earlier than Claude 4.6, and the offering's list of API model IDs confirms the values.